When a customer on a call mentions what they paid before, for instance "Last time we paid around 8," that remark outranks every other sentence in the transcript for value. The judgment is made by the discovery extraction reference of the proposal-builder skill, one of the skills in Anthropic's Small Business plugin. The reference lists such remarks among the things Claude should look for in transcripts and files them under the name budget signals.